Copying an access-rule ID from a chat message, a brewery's developer drops the prefix and gets a `400`. He restores it from an old note, and the tasting-notes generator now gets a `401` that appears nowhere in the Claude Console.

Workload Identity Federation (WIF) treats these cases differently during the token exchange. A malformed `federation_rule_id`, like a missing required request field, returns `400 invalid_request_error`. A rule ID that does not exist, belongs to an archived rule, or is not authorized for the JWT returns one shared `401 authentication_error`, which prevents callers from enumerating rules. The missing record is the useful clue: a `401` with no matching authentication history entry usually means Anthropic did not recognize the `federation_rule_id`. He should confirm the `fdrl_` ID in the Claude Console and check that the rule has not been archived.